**When a Claude Code command with `--bg` fails**

A Claude Code launch that ends with nothing started and the message `Couldn't tell whether --bg is a flag or text here, so nothing was started` means the CLI could not decide how to read the `--bg` argument. It could have been a flag or part of the text, so Claude Code did not start. A different failure comes from combining two incompatible flags: the message `--bg and --print conflict` appears when `--bg` is passed alongside `--print`, also written `-p`. Both are command-line errors.